Whether Anthropic has verified a plugin developer's identity is shown in the Claude marketplace through the developer tier on a listing. A plugin marked Verified comes from a developer whose identity Anthropic has confirmed. One plugin at that tier is the Google Ads auditing and optimization plugin from Automations.app, named Google Ads Optimizer.